Retries with longer and longer waits were a board-game publisher's fix for a rulebook-proofreading agent that stalled near the final chapter. Each retry sent a fresh instruction, and none of them moved the agent.

The session had emitted `session.status_idle`, the Claude Managed Agents (beta) event for an agent that has stopped, with `stop_reason.type` set to `budget_reached`. That value means the session's tracked list cost reached its budget. No event you send resumes a session in this state, and `user.message` is no exception, so retrying cannot help.

The fix is in the budget itself. Either change it to a value above the list cost already consumed, or remove it. The amount is in cents: "500" is $5, so a session that has consumed $5 needs a figure above 500. The paused proofreading then resumes automatically, without a follow-up message.